An escape-room chain's hint agent needs the puzzle notes for whichever room a team has booked, but the backend learns the room only at check-in, after the session already exists. The developer planned to plug the notes in at that moment.

Claude Managed Agents keeps such notes in a memory store (public beta), text documents that persist across sessions, and a store is a session resource attached only at creation. `sessions.resources.add()` does not accept `memory_store`. The backend should look up the room first and then create the session, passing the store in `resources[]`, the array that also holds `file` and `github_repository` resources. In Python:

```python
session = client.beta.sessions.create(
    agent=agent.id,
    environment_id=environment.id,
    resources=[{"type": "memory_store", "memory_store_id": room_store.id}],
)
```

Because this is a session call, it uses the `managed-agents-2026-04-01` beta header.